Work in a Claude project can be automated as well as sent in by hand. A project, available in public beta for Pro, Max, Ultra, Team, and Enterprise plans, is a single ongoing conversation in which Claude coordinates related work, and Claude can create scheduled tasks from it. For the schedules, triggers, and management of a task created this way, look to the Claude Code feature it belongs to: scheduled tasks.